**What happens when a model is disabled during a Claude Code session on Amazon Bedrock**

Losing access to a model mid-session usually doesn't end your work. Once Amazon Bedrock refuses the model as unavailable to the account, Claude Code picks a different one and carries on. Users who set up a fallback model chain land on the fallback they configured. Users without a chain can see the request fail in certain cases, a pinned model being one. For the automatic switch, the sign to look for is text that starts with `Switched to <fallback> because <model> is not available`.